A recruiting-software team writes its own IAM policy for the engineer who will connect, test, rename, and remove the link to its S3 bucket. They need an action name for each job.

Enterprise Frontier Safeguards (EFS), in beta on Claude Platform on AWS, has six `aws-external-anthropic` actions for storage destinations, the connections to your buckets. A custom policy allows them on `Resource: "*"`:

* `RegisterAccountExternalStorage` connects a storage destination.
* `ActivateAccountExternalStorage` runs **Test setup**.
* `GetAccountExternalStorage` views one destination.
* `ListAccountExternalStorages` lists your destinations.
* `UpdateAccountExternalStorage` changes a destination's display name.
* `DeregisterAccountExternalStorage` deletes a destination without deleting the S3 bucket.

Note that the list action is plural while the others are singular. The `AnthropicFullAccess` policy already includes permission to set up storage.